`signing_secret` is a string field in the response to `POST /v1/organizations/webhooks`, the beta Claude API call (header `anthropic-beta: webhooks-2026-10-07`) that creates an organization webhook endpoint. It holds the secret that Anthropic signs deliveries to that endpoint with, and its value begins with the prefix `whsec_`. No read returns the secret afterward, so the caller should store it as soon as the response arrives. Replacing it is done by regenerating the signing secret.